An astronomy club's observing planner has Claude fetch sky-condition pages, run calculations, and edit a plan file. Its maintainer has supplied the club's own encryption key and wonders whether that key reaches beyond chat text to whatever the tools leave behind.

With customer-managed encryption keys (CMEK) on Claude Platform, it does. The customer's key encrypts MCP and tool configuration, and it encrypts data stored at rest by these tools and features:

- web search and web fetch
- code execution, bash, and text editor
- computer use and browser use
- structured outputs
- MCP connector (beta), advisor tool (beta), and context management (beta)

The coverage is for data at rest. Data that isn't at rest, or that has a TTL shorter than 24 hours, uses Anthropic's key. Structured outputs are also turned off for Claude Fable and Claude Mythos models in CMEK organizations.